Email setup on the server is the prerequisite for alerts from risk detection, the self-hosted Claude Managed Agents feature that checks agents' recent sessions for risks. The order matters: set up email on the server first, because getting email alerts depends on it. Risk detection itself is then turned on in the console on that server, where the agents to review are chosen.